**I'm new to this. Everyone tells me I need "evals" before I try to lower my Claude API spend, but I've never built one. Where do I start learning?**

Two resources are the recommended starting points in the Claude Cookbook guide "Cost Optimization on the Claude API." The first is "Demystifying evals for AI agents." The second is the webinar "Evals for AI agents: how product builders get the most out of every new model." The cost guide itself treats building evals as outside its scope, so it points readers who need help to those two. An eval is a set of test cases that measures how often your agent produces the right result, and you need one so that a cheaper configuration doesn't cause a severe drop in quality that goes unnoticed.